Helen is an Owner of her company's Claude organization. A product was renamed, and she wants to clean the old name out of what Claude has learned, both for the launch channel and across the whole workspace. Asking Claude about entries one message at a time feels slow.

Owners have a second route. In Claude Tag's admin settings on claude.ai, an Owner of the Claude organization can view, edit, and delete a channel's notes and the workspace notes. Channel notes are the memory notes Claude uses in one channel only, and workspace notes are the ones Claude can use in every channel.

Helen opens Claude Tag's admin settings, reads the launch channel's notes and the workspace notes, edits entries with the old name, and deletes those that no longer apply. Colleagues who aren't Owners can still change notes by talking to Claude in the channel.